**Q: My call to the Fusion connector hit a 60-second device timeout. I'm assuming it ran in the background and I just lost the response. Is that how it works?**

That assumption is mistaken, according to the CAD adapter reference in the Claude for Manufacturing plugin. A 60-second device timeout on the Fusion connector means the call was not delivered; it does not mean the call ran silently. To avoid it, the reference advises keeping each call under about 25 seconds and splitting long work across several calls. Toolpath generation is handled the same way: it is polled across calls.